An overwhelming majority of the inaccurate answers that analytics agents give can be traced to three causes, by Anthropic's account. An agent may be unable to pick the correct fields among many viable ones, may rely on assets or knowledge that have gone stale, or may miss the right information in a vast search space. These are labeled concept <> entity ambiguity, data staleness and retrieval failure in "How Anthropic enables self-service data analytics with Claude", published in June 2026.